`stats` and `usage` are the optional fields of a `SessionThread`, the object that represents one agent's thread in a Claude Managed Agents (beta) session. The object also carries `id`, `status`, `agent`, `parent_thread_id`, `workflow_run_id` and `archived_at`. Since the two optional fields may be missing, check for them before reading. `workflow_run_id` has a value only on threads belonging to a dynamic workflow run, a job the agent starts for work with many pieces; on all other threads it is null.